**I left `limit` off my Compliance API activities call and got 100 rows. Later, with more data waiting, I got a page with fewer. Is something broken?**

That is expected behavior for the Activity Feed. The default `limit` is 100, and you can raise it to a maximum of 5,000. The value is a cap on each response, so a page can hold fewer than `limit` activities while `has_more` is still `true`. Don't treat a short page as the end; stop only when `has_more` is `false`. As for ordering, activities arrive newest first, and when several share the same `created_at`, the activity ID breaks the tie.